**Memo: what happens to Security posture records when we delete an organization**

We plan to delete one of our Claude Enterprise organizations next month. Several people there have made attestations on the Security posture page in claude.ai, recording how the organization stands on Anthropic's recommended controls. This memo sets out what exists and what the deletion changes.

*What Anthropic stores today.* For each control, Anthropic keeps the latest attestation and any comment saved with it. This holds even for an organization that uses customer-managed encryption keys, zero data retention for Claude Code, or a HIPAA-ready Enterprise plan.

*What the Activity Feed holds.* In the Compliance API, every attestation activity that a person caused names them by user ID and by their email address at that time, and includes the request's IP address and user agent. A key that covers the organization and has `read:compliance_activities` or `read:org_audit` can read those values. It still can after the person leaves the organization or their account is deleted.

*What deletion does not do.* It does not remove these activities. The Activity Feed retains activities for 6 years.

*What deletion does.* The organization's own keys stop working. Any job that authenticates with one of them will fail from that point, so a read that depends on such a key has to finish beforehand.

*If we copy the activities first.* The user IDs, email addresses, IP addresses and user agents are personal data, and our copy would outlive each person's membership. The people who attest need to hear from us before we collect it.